An IT administrator, Bram, gets a message from a developer: Claude Code "behaves strangely" on a freshly set-up laptop. Bram's usual routine is a string of questions about which version is installed and which account is signed in.

Three Claude Code commands shorten that exchange. He first asks the developer to run `/status`, which shows the account, model, working directory and version in one place. Next comes `/doctor`, which diagnoses install and environment issues, a sensible check on a new machine.

If the problem survives both steps, `/feedback` reports the issue to Anthropic, and `/bug` is an alias for it. The report goes out with session context attached.